**Q: After the product-legal setup interview finishes, where do my answers end up? I'd like to open the file and read it.**

The cold-start interview of the `product-legal` plugin (anthropics/claude-for-legal) writes your completed practice profile here:

```
~/.claude/plugins/config/claude-for-legal/product-legal/CLAUDE.md
```

If the parent directories don't exist yet, the skill tells Claude to create them. The file's layout follows a template kept at `${CLAUDE_PLUGIN_ROOT}/CLAUDE.md`, which Claude uses as the section scaffold. Both files are named CLAUDE.md, so mind the difference: the one in the plugin root supplies the structure, and the one under the config path holds your finished profile.